Anthropic's guide "The AI investment firm" lists four main use cases for Claude in front-office research and diligence. The first is updating and building models in Excel. The second is processing events overnight, such as an earnings release. The third is researching the team's archives. The fourth is conducting deep research, diligence and red-teaming, where red-teaming means arguing against the team's own thesis.